**App updates on macOS and Windows use two routes**

An endpoint administrator at a publishing house pinned a proxy for Claude Desktop on 3P, yet some Macs and Windows PCs still make direct connections when the app updates.

On macOS and Windows, the update check and download follow two settings. The app contacts the update hosts through the app proxy, which comes from `egressProxyUrl` or `egressProxyPacUrl` if set (Claude Desktop 1.44121.1 or later) and otherwise from the OS. The platform's updater follows the OS proxy settings only. The update hosts must be allowed on both.

She has two ways to keep updates off a direct path. She can set the OS proxy on each device, or she can set `disableAutoUpdates` and distribute updates herself. If an MDM profile sets `disableAutoUpdates`, the app ignores both proxy keys in a local configuration file, so the pinned key belongs in the profile too.